One spouse was born in 1958 and the other in 1961, and their advisor needs to know at what age the meeting prep will treat each as due for mandatory withdrawals. The `/pre-meeting` skill in Anthropic's Claude for Financial Advisors plugin sets an order for finding the RMD (required minimum distribution) age. If the CRM, the firm's client relationship system, gives an age, Claude uses it. Otherwise Claude goes by birth year: 73 for those born 1951-1959 and 75 for those born 1960 or later. A household member born before 1951 has already reached it.

With no age in this couple's CRM record, the skill's rule gives 73 for the older spouse and 75 for the younger. A member who is at or approaching the RMD age is listed under Planning Opportunities in the prep doc.